The Zoom plugin for Claude, a partner-built plugin in anthropics/knowledge-work-plugins, records what its Component View UI customization reference calls a "forum expectation mismatch". The Zoom Meeting SDK supports adding custom toolbar buttons. Removing all built-in controls, such as Participants, Audio, Video and Share, is not always supported. The reference adds that CSS-hacking the Zoom UI is brittle and can break across SDK updates.